Better chart accuracy at lower cost is available from Claude Sonnet 5.5 without turning effort, the control on how much it thinks, up to its top levels. Testing compared two setups: `high` effort with the ability to manipulate the image, and `max` effort without it. The first read charts more accurately for a fraction of the price. The change that matters more for charts is therefore adding crop, zoom, or code-execution tools for the image.